The founder of a two-person software subscription business pulls his Stripe records to check them against the bank. He sees a long number where he expected a date and amounts that look a hundred times too big.

Anthropic's Small Business plugin explains the format in the settlements reference of its month-end-prep skill. Stripe calls its settlements Payouts, and the Stripe connector returns payout objects plus the balance transactions within each payout. The key fields are:

- `id`, the payout ID
- `arrival_date`, a Unix timestamp of the bank arrival date
- `amount`, the net payout in cents, with fees already deducted
- `status`, where only `paid` is used for reconciliation

The long number is the Unix timestamp, and the large amounts are cents. The founder keeps only payouts with status `paid` and compares their net amounts and arrival dates to his QuickBooks deposits.